A developer at a ticketing company logs the `id` from every delete response and every webhook event that his Go service receives from the Claude API. He has learned that those fields are deprecated and wants to know what replaces them.

The replacements are ID fields named after the resource. Version 2.22.0 of the Anthropic Go SDK, released on 2026-12-14, added `skill_id`, `message_batch_id`, `telemetry_destination_id` and similar fields to delete responses and deprecated their `id`. For webhook event data it added named resource IDs such as `session_id` and deprecated `data.id`.

The change spread in later releases. Version 2.25.0 (2026-12-18) applied it to Claude Tag delete responses, and version 2.26.0 (2026-12-21) to more delete responses. His logging should read the named field, for example `message_batch_id` after deleting a message batch.